**Q: Why does the supplier-quote-request skill in Claude for Manufacturing make such a fuss about the PPAP level? A PPAP is a PPAP, surely?**

It isn't, according to the skill, which states that "PPAP level is not a detail." PPAP is the automotive production-part approval package, and a supplier submits it at a stated submission level that changes the cost materially. Level 1 is a warrant. Level 3 is a full package containing dimensional results, material and performance test results, process flow, PFMEA and control plan. Those two levels ask a supplier for very different amounts of work. The skill's `quality-clauses.md` file describes quoting the wrong level as a real and unpleasant cost surprise, and as one of the more common ones.